A client wants a short call on Thursday, and Theo, a video producer, is already in the project's Slack channel. He would like to offer a time without leaving the thread.

Google Calendar is connected on his claude.ai account, which makes it a personal connector that Claude Tag can use for his own requests. He posts:

```
@Claude find a free 30-minute slot on my calendar Thursday afternoon
```

Claude replies in the thread with a prompt only Theo can see, asking whether it may use his connectors for this request. He chooses **Allow with review**. Claude reads the calendar with his account's access and shows him the slot it found. After Theo approves the slot, Claude posts it to the thread. A teammate posting the same words would never get Theo's calendar used for their request.